Links that a user types into a message may be fetched by a Claude Managed Agents agent unless that behavior is turned off. The setting is all or nothing: `all` is the default, `none` disallows such URLs, and no `only` or `except` list is available to pick a subset. In the Anthropic Terraform provider, the `anthropic_beta_agent` resource holds this switch in the `web_fetch` tool's configuration, at `tools.agent_toolset_20260401.configs.web_fetch.url_sources.user_input`.

```terraform
# the default
user_input = { all = {} }

# do not fetch URLs from user messages
user_input = { none = {} }
```